A standardized summary is a structured summary that follows a predetermined format, and Claude can generate these for legal documents. Legal professionals can use them to grasp the key points of various documents quickly. Standardization can improve readability, make comparison between documents easier, and enhance overall comprehension, especially where the material contains complex legal language or technical jargon.